Payoff timelines, growth projections and budgets can appear as interactive charts inside a conversation when an agent calls custom tools that draw them, and their sliders recalculate client-side. A personal finance assistant built on Claude Managed Agents works this way in a CopilotKit chat. Each thread becomes a managed session, and replies arrive token by token over the AG-UI protocol, thanks to the upstream `@ag-ui/claude-managed-agents` package on npm. Anthropic's claude-quickstarts repository holds this app as `copilot-kit-ag-ui/`.